**Q: Outside counsel sometimes emails me about a new rule that never shows up in my feeds. I'm assuming I can just paste that into the regulatory-legal plugin and have it checked against our policies. Is that right?**

That's right. The feed configuration template for the regulatory-legal plugin in Anthropic's claude-for-legal repository sets manual entry to enabled. Pasting in any regulatory development triggers a policy diff, meaning a comparison against your policy library, along with gap tracking. No feed subscription is needed for this to work. The line in the config reads:

```markdown
**Manual entry:** Enabled — paste any regulatory development to trigger diff + gap tracking.
```